**Telling an oversized upload from full storage**

A weather analytics startup sends large sensor datasets to Anthropic's storage so that Claude can process them with the code execution tool. Its uploader reports every size-related failure as "out of space," which leaves operators guessing at the fix.

The Files API has two separate limits, each with its own status code:

| Error | Status | Cause |
| --- | --- | --- |
| File too large | 413 | The file exceeds the 500 MB limit per file |
| Storage limit exceeded | 400 | The organization has reached its 1 TB storage limit |

On a 413, the developer splits the dataset into files within 500 MB. When the organization hits 1 TB, she removes unneeded files with `DELETE /v1/files/{file_id}`. Other Files API problems, such as an invalid file name, also return 400, so her uploader surfaces the error message too.